Amara's design tool is listed in Claude's Connectors Directory with a Verified listing. She told Claude her panel may show anything under `example.com`, yet `editor.example.com` loads and `labs.example.com` doesn't.

Her panel is an MCP App view, and her declaration is the wildcard `https://*.example.com` in `_meta.ui.csp.frameDomains`. For a directory connector, what a wildcard entry matches depends on the origins that the listing allows:

* If the listing has the same wildcard or a wider one, the entry matches every host below the domain.
* If the listing is narrower, the entry matches only the listed origins that fall inside the wildcard.

Amara's listing allows just `https://editor.example.com`, so her wildcard matches only that origin. The labs site can't load until the listing allows it too. Claude shows no message when it blocks an origin for a directory connector, so her view needs a fallback.